A user who types "onboard me", "configure privacy" or "set up the privacy plugin" is asking for setup of privacy-legal, a plugin in anthropics/claude-for-legal. The same need arises on first use, when no CLAUDE.md practice profile exists yet, or when that file still holds unfilled placeholders. Wanting to repeat the interview or check integrations again counts too. All of these cases are what the cold-start-interview skill is meant for.